"Safe to run - only removes branches already deleted remotely" is how the README of Anthropic's Commit Commands Plugin for Claude Code describes one of its three slash commands. The occasions it gives for using it are a local branch list crowded with stale entries, the period after several pull requests have been merged and their remote branches deleted, and regular repository maintenance. The command recommended for this periodic tidying is `/clean_gone`.